**Mapping Claude's points to a real display**

If your application shrinks screenshots before returning them, the points Claude sends need to be scaled up again before use on the actual screen. Positions are measured in pixels of the full-display screenshot, starting from its top-left corner. That remains true after Claude views a close-up through `zoom`, so the zoomed image is never the frame of reference. The rule covers every `coordinate`, `start_coordinate` and `region` value, plus what `cursor_position` reports, in Claude's computer use toolset `computer_toolset_20260801`.